Unexpected benefits that users stumbled on, friction that appeared in practice, and workarounds invented where the technology didn't quite match a workflow often reveal more about an AI pilot than its numbers do, according to Anthropic. A review should still begin with the figures before going past surface metrics to these "anecdotal" proof points. Such a post-mortem after every pilot is recommended in Anthropic's Enterprise AI Transformation Guide.